When an administrator takes down a profile picture that belongs to a different member, Claude's compliance activity feed keeps a record of the removal. To find out whose picture it was, read the record's `user_id` string, which contains the tagged ID of the affected member. These records come from `GET /v1/compliance/activities` in the Compliance API, and their `type` value is `org_member_avatar_removed`.